**`/status` for helper script problems in Claude Code**

`/status` is the Claude Code command that a developer runs to see why an Enterprise Admin Console script didn't run. It applies to both the **Helper script** from the console's **Connection** page and the **OTLP headers helper script** from its **Telemetry & updates** page, in organizations that manage Claude Code in the terminal from the console. The developer enters it in Claude Code:

```
/status
```

Claude Code checks each script before running it, and a failed check keeps the script from running.